Interaction shape, in Claude Platform's eval health checklist, means the form an exchange with the model takes: a single turn, a long multi-turn conversation or an agentic run. The check requires the shape of an evaluation suite (an eval) to match the shape of real use. A single-turn eval misses effects that surface only in long multi-turn or agentic settings, and the reverse holds as well. An obvious mismatch in shape should be named up front for readers of the results.